# Code review: a refresh job that retries everything

This Python job belongs to a product that uses Linked billing (beta, Claude API), where customers pay for the product's Claude usage through their own Claude organization. It renews each customer's access token at `auth.claude.com`. All function and exception names are the team's own.

```python
def refresh_all():
    for customer in customers_with_refresh_token():
        try:
            store_tokens(customer, refresh_tokens(customer))
        except RefreshRefused:
            retry_later(customer)
```

**Comment 1: add a pause switch.** The app's default workspace is where requests with customers' own access tokens run. If someone archives it while customers' tokens still run there, refreshing those customers must stop immediately. Until a new default workspace is chosen, their refreshes return `invalid_grant`. Afterward, a refresh ends the connection, so `retry_later` would cause exactly that. Each customer who had a refresh token must then link again.

**Comment 2: log the error code.** `unauthorized_client` on a working token is what `auth.claude.com` returns for every refresh once the operator service account, the account that bills linked customers, has been changed or archived. A token that was already revoked or expired reports `invalid_grant` after a change, and either of the two errors after an archive. The code narrows the cause without always settling it, so check the Console too.

**Comment 3: a successful refresh can still be the wrong one.** During a planned move to another default workspace, this job shouldn't count as the required refresh if it runs in the first few minutes after **Save** is clicked. The change may not have reached `auth.claude.com`, and the tokens returned can still run in the earlier workspace. Wait a few minutes, refresh everyone who has a refresh token, have customers without one approve again with the same scope, and only then consider archiving the earlier workspace.